Anthropic's role, data controller or data processor, decides which document is relevant to personal information on a Claude for Work plan (Team or Enterprise). In the controller role, while providing Claude services to an organization, Anthropic's collection, use and sharing of personal information is described in its Privacy Policy. Claude for Work use in which Anthropic is the data processor falls outside that Privacy Policy.